**I figured adding our own encryption key to Claude Enterprise is purely a backend change that users won't notice. True?**

That's not the case. Adding a customer-managed encryption key (CMEK), for example from Google Cloud KMS, turns off or changes some Claude Enterprise features, and the effect reaches every user because CMEK applies to the entire organization.

You also can't back out, since the key can't be removed or replaced once it is added. If you want to see how Claude Enterprise works with CMEK before committing, set it up in a separate organization. Learn which features turn off or change before you start, and tell your users about those changes after the key is configured.